A team whose code is private, or split over multiple repositories, may want Claude to search that code semantically, look up symbols, retrieve files and navigate between repositories. The Claude marketplace lists a connector that claims to cover those tasks across a whole codebase, with private and multi-repo setups explicitly included. It is the Sourcegraph connector, which links Claude to the code intelligence APIs of Sourcegraph.